Binder Gauntlet, the protein binder design guide in Anthropic's anthropics/life-sciences repository, states that an organisation can hold more than one grant from the program that reviews declared use cases. Each grant is one team and its declared use case, with up to 100 seats. An admin adds another use case in the Verification Portal, where it is reviewed like the first. The guide notes that, when it was written, only the organisation's default grant applied outside Claude Science and the Console.